**Unit tests that guard a Claude coordinate pipeline (Python)**

Coordinates from Claude refer to the image after Claude resizes it, so a pipeline must predict that size. The function under test is Anthropic's reference implementation, which applies both the edge limit and the visual token limit:

```python
import math

def count_image_tokens(width, height):
    return math.ceil(width / 28) * math.ceil(height / 28)

def resized_size(width, height, max_edge=1568, max_tokens=1568):
    def fits(w, h):
        return (
            math.ceil(w / 28) * 28 <= max_edge
            and math.ceil(h / 28) * 28 <= max_edge
            and count_image_tokens(w, h) <= max_tokens
        )
    if fits(width, height):
        return (width, height)
    if height > width:
        resized_h, resized_w = resized_size(height, width, max_edge, max_tokens)
        return (resized_w, resized_h)
    aspect_ratio = width / height
    lo, hi = 1, width
    while lo + 1 < hi:
        mid = (lo + hi) // 2
        if fits(mid, max(round(mid / aspect_ratio), 1)):
            lo = mid
        else:
            hi = mid
    return (lo, max(round(lo / aspect_ratio), 1))

assert resized_size(1920, 1080) == (1456, 819)
assert resized_size(1075, 1520) == (924, 1307)
assert resized_size(1075, 1520, max_edge=2576, max_tokens=4784) == (1075, 1520)
```

The first assertion fails if someone swaps in a shortcut that scales the long side to 1,568 px. That shortcut yields 1568×882 for a standard-tier model and throws every coordinate noticeably off.

The second catches the most common cause of misalignment: concluding that no resize occurred because both sides are under the edge limit, when the token limit triggered one.

The third checks tier configuration. Standard-tier models allow 1,568 px per side and 1,568 visual tokens; high-resolution-tier models allow 2,576 px and 4,784 tokens.

Add one more test around your rescaling code. Claude pads images to multiples of 28 px, so 924×1307 becomes 924×1316. Confirm that normalization divides by 1307 and never by 1316, since the padded size scales every coordinate by a small amount.